**Can I funnel all my MCP server's logs to the client over the subscriptions/listen stream? One central log feed seems tidier.**

No, that is prohibited. In Model Context Protocol (MCP) version `2026-07-28`, the log notification `notifications/message` is request-scoped. The server MUST NOT deliver it on a `subscriptions/listen` stream, nor on any other stream besides the one carrying the response to the request that set the log level through `io.modelcontextprotocol/logLevel` in its `_meta`. If request A asked for logs, its messages travel only on A's response stream, never on that of request B. MCP Logging is deprecated as of this version, and existing implementations SHOULD migrate to `stderr` for stdio transports or to OpenTelemetry for structured observability.